Windsor.ai for Finance, the Claude marketplace plugin made by Windsor.ai, carries the developer tier Verified. In the marketplace, that label marks plugins that come from developers whose identity Anthropic has verified. The listing files the plugin under three categories: Finance, APIs and Finances.